# Decision guide: locking the transcript language in Zoom RTMS

Zoom RTMS, which delivers media to apps over WebSockets, offers explicit Language Identification (LID) control in its transcript media handshake. The RTMS connection reference of the Zoom Plugin, a partner-built Claude plugin in Anthropic's knowledge-work-plugins repository, shows the setting and says when to switch LID off.

## Where the choice is made

The setting lives in the middle of the handshake sequence. A client first sends a handshake request (msg_type 1) on the signaling WebSocket and learns the media server URL from the response (msg_type 2). After connecting to the media WebSocket, it sends the media handshake request (msg_type 3), which is the message that carries the LID option. The server confirms with msg_type 4, and the client sends Ready to Receive (msg_type 7) before data flows.

## When to choose `enable_lid: false`

The reference recommends this value in three situations:

- The meeting should stay on a known language.
- Switching between languages is undesirable.
- More predictable downstream transcript processing is wanted.

Setting it to `false` locks the transcript to the language in `src_language` instead of auto-switching.

## What the message looks like

Here `media_type: 8` selects TRANSCRIPT, `content_type: 5` means TEXT and `src_language: 9` means English. The variable `idValue` holds the meeting or session identifier, and `signature` is the connection's HMAC-SHA256 signature.

```javascript
mediaWs.send(JSON.stringify({
  msg_type: 3,
  protocol_version: 1,
  meeting_uuid: idValue,
  rtms_stream_id: streamId,
  signature,
  media_type: 8, // TRANSCRIPT
  media_params: {
    transcript: {
      content_type: 5,   // TEXT
      src_language: 9,   // English
      enable_lid: false  // Lock to src_language instead of auto-switching
    }
  }
}));
```